A research computing manager spent days tuning the standalone Claude Science app for her drug discovery group: Modal for running jobs, NVIDIA BioNeMo NIM, and two custom connectors. She has budgeted ten minutes for the move into Claude, figuring the configuration will follow along.

She needs more time than that, because most organization settings from the app don't carry over to Claude Science in Claude. Modal, NVIDIA BioNeMo NIM, and custom connector settings are specifically left behind. When she sets up Claude Science under **Organization settings > Claude Science**, she should review four areas: plugins, connectors, network access, and memory.

A few things do carry over. The organization's package mirror moves to the virtual machine on members' computers, except in HIPAA organizations, and the **SSH** setting carries over where SSH is available, though members connect each machine again.